**Claude API keys and access tokens inside an agent**

A Claude API key or Claude API access token should not be given to an agent on Claude Managed Agents (beta), even in a vault. Code in the sandbox can use it to call the Claude API directly and do anything the credential allows, such as starting or deleting sessions or using web search and web fetch. The agent's tool settings, approvals and budget do not apply to those calls. In a `limited` environment, code can make them only if `allowed_hosts` lets the sandbox reach `api.anthropic.com`.